**Abort the run when credentials expire**

*If my inventory tool fails because its upstream token expired, further turns are pointless. I believed the Claude tool runner forwards every result with no chance to look. True?*

That belief is mistaken. The tool runner (a beta Claude SDK helper that automates the tool-calling loop) lets you examine a tool result before it returns to Claude. The helper is `generate_tool_call_response()` or `generateToolResponse()`, depending on the SDK's naming.

When the result shows the expired-token error, you have two options. Stop early and end the run, or handle the error yourself. This is called error interception, and it needs no hand-written loop. It is an SDK feature, so no API parameter is involved.